`~~knowledge base` is the placeholder that the Enterprise Search plugin in anthropics/knowledge-work-plugins uses for its knowledge base category, standing for whichever such tool the user connects. Two servers are included for it, Notion and Guru. Confluence and Slite appear in the plugin's connector table as other options for the same category.